Account executives at a cybersecurity vendor keep asking their enablement lead the same thing before calls: what do we say about this rival? He wants a single sheet they can scan in a minute.

That sheet is a competitive battlecard, which the competitive-brief skill in Anthropic's marketing plugin defines as a one-page reference for sales and marketing teams. The skill lays out its sections: Header, Quick Overview, Their Pitch, Strengths, Weaknesses, Our Differentiators, Objection Handling, Landmines to Set, Landmines to Defuse and Win/Loss Themes, along with guidance on maintaining the card.

The "landmines" are questions. Those to set are ones reps ask prospects early to highlight their own advantages, and those to defuse are ones a competitor might prompt prospects to ask, paired with prepared responses. Following this outline, the enablement lead can fit the rival's story and his team's answers on one page.